A ferry company's timetable assistant runs on Claude Opus 5.5 and returns Claude's earlier thinking blocks with each turn. Its developer wants two things: a say in what happens when that reasoning no longer matches the conversation, and a record of when it happens.

The mismatch is caught by the prefix check, which fails when `system`, `tools` or an earlier message changed after Claude produced a thinking block. One beta header on the Claude API, `thinking-binding-controls-2026-08-01`, covers both wishes. On the request side, it adds the setting `thinking.block_binding.prefix_mismatch_behavior`, which chooses the outcome of a failed check. On the response side, it adds an `input_transformations` array.

In the Python SDK, the header goes in the `betas` list of `client.beta.messages.create`:

```python
betas=["thinking-binding-controls-2026-08-01"]
```

The header can also be sent with the setting left unset, which gives the array alone.